**Choosing names that won't collide or confuse**

An engineering manager is reviewing an internal Claude Code plugin whose commands are called `test` and `run`. She worries that nobody will know what they do and that they may clash with other commands. The plugin-dev command-development skill (anthropics/claude-plugins-official) addresses both worries.

Plugin commands carry a namespace label such as `(plugin:plugin-name)`, or `(plugin:plugin-name:utils)` for a file in a `utils` subdirectory. According to the skill, namespaces group commands logically, are shown in `/help` output, avoid name conflicts, and organize related commands.

For the names themselves, the skill gives four conventions: use descriptive action names, avoid generic names such as test or run, consider a plugin-specific prefix, and use hyphens for multi-word names. She asks the author to rename both commands on those lines. The skill's broader design advice gives `review-pr` and `fix-issue` as examples of hyphenated verb-noun names.